**How Claude API capacity refills: the token bucket**

Picture a container that drains a little with each use and is topped up steadily, never past its rim. That is the idea behind the token bucket algorithm, which the Claude API uses for rate limiting. An organization's capacity is replenished continuously up to its maximum limit. No clock tick empties a counter, so waiting for the start of the next minute to receive a fresh allowance rests on a wrong model of the system.

A rate limit is the maximum number of API requests an organization can make over a defined period. The period in the name of a limit can be longer than the interval over which it is enforced. Sixty requests per minute, for instance, might be enforced as one request per second. A batch script that fires many calls at the same instant can therefore see rate limit errors even though its total for the minute is modest.

Rate limits are one of two families of limit. The other, spend limits, sets the maximum cost an organization can incur for API usage in a month. The API enforces its service-configured limits for the organization as a whole, and the organization may add user-configurable limits for its own workspaces.

Both families describe ceilings. They state the most usage that is allowed and do not guarantee a minimum amount of capacity. Their purposes are to prevent abuse of the API, to reduce unintentional overspend and to share resources fairly among users, while disturbing common customer usage patterns as little as possible.